**Got `schema_enforcement_failed` for the first time. Can I salvage the response?**

*It has a tool call that looks perfectly valid. I'm on the Claude API with Resumable Messages enabled, and there's no `available` token. I'd like to execute the call and keep the rest.*

Throw it away. `schema_enforcement_failed` is a rare stop reason, and when a response without an `available` token ends with it, you discard the response and leave its tool calls unexecuted, however well-formed they appear.

The Resumable Messages beta has one more stop reason with the same ban on tools: `refusal`. If a response with no `available` token stops there, don't run its tool calls either, and move to your handling for refusals and fallback. The instruction to discard the response is stated for `schema_enforcement_failed`.